**When one lookup misses half the question**

A member of a car-sharing club types, "I scratched the door and returned the car late. What do I owe?" Fatima's app ran one search of the club's help articles before calling Claude, and it found only the late-return policy. She started writing rules to split questions into several searches by hand.

The Claude API offers another arrangement. Instead of searching first, the app gives Claude a tool that searches the help articles. Claude decides when to search and writes the search terms, and the app runs each search and sends back what it found. Here Claude can search for damage and then search again for late returns.

The cost is time. Each search Claude asks for needs another request from Fatima's app, so even one search takes two requests instead of one.